**Q: I just dropped a new skill into my skills folder. Restarting Claude Code is the only way to get it picked up, right?**

No. Claude Code 2.1.152 (May 27, 2026) added the `/reload-skills` command, which re-scans skill directories without restarting the session:

```text
/reload-skills
```

The same release covered the automated case, where a hook installs skills for you. A `SessionStart` hook, which runs as a session begins, gained the ability to return `reloadSkills: true`. That value triggers a re-scan of the skill directories, so skills installed by the hook become available in the same session. Use the command after adding a skill by hand, and the hook return value when the hook does the installing.